An energy utility's outage-report summarizer runs on Amazon Bedrock (bedrock-runtime). Its developer read that the Claude SDK can pass declined requests to another model, saw Claude Mythos 5 supported elsewhere, and planned around that model.

The feature is client-side fallback: SDK middleware that retries a refused request on the next model in a list. Support differs by platform, and on Amazon Bedrock (bedrock-runtime) Claude Mythos 5 is not included, although it is listed for Amazon Bedrock and for the Claude API.

On bedrock-runtime, client-side fallback is in beta on the Messages API for eleven models: Claude Mythos 5.2 and 5.1; Claude Fable 5.2, 5.1, and 5; Claude Opus 5.6, 5.5, and 5; Claude Sonnet 5.6 and 5.5; and Claude Haiku 5.5. The developer picks from these, adds the middleware to the client, and calls the SDK's beta Messages methods.